# Worked example: three unpushed commits and a Claude Code cloud session

Priya is leaving for a conference and wants Claude Code to write tests for her latest work. Her laptop will be shut, so she considers a cloud session, which runs on cloud infrastructure instead of on her machine. Cloud sessions are available on Pro, Max, Ultra, and Team plans, and to Enterprise users with premium seats or Chat + Claude Code seats.

A cloud session suits a long task under two conditions: the computer can't stay on, and everything the task needs is in the GitHub repository. Priya meets the first. She doesn't meet the second, because her last three commits exist only on the laptop.

**What happens if she starts anyway.** Her repository has the Claude GitHub App installed. Started from the terminal, the cloud VM clones the GitHub remote of her current directory, at her current branch, and takes nothing from her local checkout. The session carries on after she closes the lid, but the three commits aren't in the clone, so Claude has no way to write tests for them.

**What she should do.** Before leaving a long task, she lists what Claude will need and checks where each item lives. Here the list includes the three commits, which are on the laptop. She pushes them and then starts the session:

```bash
git status
git push
claude --cloud "Write tests for the last three commits on this branch"
```

The result would differ for a repository with no git remote, or one without the Claude GitHub App. In those cases Claude Code uploads the local repository instead of cloning from GitHub.

Priya makes the same kind of list for any work she hands to Claude and won't be watching.